**LiteLLM with Claude Sonnet 5.6: timeouts during thinking**

LiteLLM users who call Claude Sonnet 5.6 need to avoid timeouts while the model thinks, and so do users of any other client that waits for text. Thinking can't be disabled on Claude Sonnet 5.6, and each thinking summary, the condensed form of the reasoning, arrives only after the reasoning ends. Review how the client handles that waiting period as part of the migration.